Someone picking up a draft AI usage policy learns five things before reaching its header: whether citations came from web search or training knowledge, what was read (the practice profile and how many model policies), how many `[review]` items and open questions need judgment, how current the search was, and that the draft goes to the approver and stays undistributed until adopted. The lines are labeled Sources, Read, Flagged for your judgment, Currency and Before relying. Together they form the reviewer note that the ai-governance-legal plugin's policy-starter skill, published by Anthropic, adds per the practice profile's `## Outputs` section.